`disableAllHooks`, `disableSkillShellExecution` and `"skipWebFetchPreflight": false` are Claude Code settings whose precedence changed in version 2.1.353. When they are placed in user settings, they win over a project's `.claude/settings.json`. They don't win over `settings.local.json`. For the third setting, the change concerns the value `false`:

```json
"skipWebFetchPreflight": false
```